**I used Claude while preparing a paper. There's one standard rule on declaring AI use that all journals follow, isn't there?**

There isn't a single rule. Lesson 21 of Claude Academy's AI Fluency for Scientists (beta), a 3-minute lesson titled "Find out what you have to disclose", explains that many journals, funders and institutions now have rules on the use of AI. Those rules cover what you have to disclose, who counts as an author, and whether you may use AI when you review other people's work. They differ from one body to the next, and they change over time, so the requirements of one journal don't tell you what another asks for.